An on-call engineer has a feeling that tonight's red builds look familiar, but he is already drafting a fresh theory in the incident channel. A teammate asks whether anyone has checked what happened last time.

The Known causes section of the example test-failures reference in Anthropic's On-Call Kit gives one instruction: check `lessons.md` for entries tagged `#test-failures` before theorizing. Its reason is that the same three causes account for most repeats. In practice he opens `lessons.md`, looks for that tag, and compares the recorded entries with tonight's symptoms before proposing anything new. The section does not list the three causes itself; it points to the tagged entries. The claim about three causes belongs to a worked example labeled fictional, so a real team's reference would reflect its own incident history.